**Advisor tool: three triggers for a model check**

The advisor tool works in Claude Messages API requests that use async tools, the feature for answering slow tool calls right away and finishing them later. Its `model` must support async tools if the request has any of these:

- the wait tool
- a running result, meaning a `tool_result` with `status: "running"`
- a late result, sent afterward for the same call

With an unsupported advisor model, the request returns a 400 error.